**Q: I'm reading up on the vendor behind the RSVPify connector for Claude. It's a Chicago company, isn't it? And what does it say about its customers?**

Yes, RSVPify is headquartered in Chicago, Illinois. On its Claude marketplace listing, RSVPify says it is trusted by over half of the Fortune 500. The company also states that its event operations platform is equipped with enterprise-grade security, robust branding controls and bidirectional integrations, and that it is built to work the way modern event teams want to work. The customer figure and those feature descriptions are RSVPify's own claims about itself. Its website, where the listing points readers for more information, is rsvpify.com.